`SESSION_MEMORY_PROMPT` is the Python string constant that holds the summarization instructions in the Claude Cookbook's session memory compaction recipe (January 2026, set up with `claude-sonnet-4-6`). It asks Claude to compress the conversation into a structured summary that keeps everything required to continue the work seamlessly. The summary targets the assistant's ability to keep working, not human readability. The prompt opens with these words:

```text
Compress the conversation into a structured summary
that preserves all information needed to continue work seamlessly. Optimize for the assistant's
ability to continue working, not human readability.
```